**Troubleshooting: Messages API returns 400 after switching to `anthropic-version: 2026-10-21`**

*Symptom.* Requests to the Claude Messages API that worked before now fail with a 400 error, and the recent change was the API version.

*First check.* Confirm which version the request actually sends. Every Claude API request must carry the `anthropic-version` header. Hand-written HTTP code sets it explicitly, while Anthropic's client SDKs fill it in automatically. If the value is `2026-10-21`, look for the three causes below.

*Cause 1: a removed sampling parameter.* The request body contains `temperature`, `top_p` or `top_k`. All three were removed in `2026-10-21`, and sending any one of them produces a 400 on every model. Delete the fields. Shared request builders and default configuration files are worth searching too.

*Cause 2: a document in an assistant turn.* A `document` block sits directly in a message whose role is `assistant`. This version rejects that placement with a 400. Inspect any code that builds conversation history and stop it from putting `document` blocks into `assistant` messages.

*Cause 3: citations in a user turn.* A `user` message contains a `text` block whose `citations` array has entries. The request fails with a 400 whether that `text` block is placed directly in the message or nested inside a `search_result` block. The rule applies to non-empty arrays, so remove the entries from such blocks before sending.

A single request can break more than one of these rules, so check all three before retrying.